**Q: How do I look up the spend limits on our org and get rid of one we no longer want? Using the TypeScript SDK.**

Three beta methods on `client.beta.organization.spendLimits` in the Anthropic TypeScript SDK cover this.

```ts
const all = await client.beta.organization.spendLimits.list({ ...params });
const one = await client.beta.organization.spendLimits.retrieve(spendLimitID);
const removed = await client.beta.organization.spendLimits.delete(spendLimitID);
```

To see them all, `list` sends GET /v1/organizations/spend_limits and returns `BetaSpendLimitsPageCursor`. To fetch a single limit, `retrieve` sends GET /v1/organizations/spend_limits/{spend_limit_id} and returns `BetaSpendLimit`. To remove it, `delete` sends DELETE to that same ID path and returns `SpendLimitDeleteResponse`, a type name without the `Beta` prefix. Both `retrieve` and `delete` take the spend limit ID as their only argument.